A freelance app maker wants Claude to write the message shown after someone books a yoga class, and she wonders what to tell it first.

The ux-copy skill in Anthropic's Design plugin, which writes and reviews interface text, asks for four inputs:

- **Context**: what screen, flow or feature is it?
- **User state**: what is the user trying to do, and how are they feeling?
- **Tone**: formal, friendly, playful or reassuring?
- **Constraints**: are there character limits or platform guidelines?

Her request can cover all four in a single line:

```
/ux-copy booking confirmation screen; user just reserved a class and wants to know it worked; friendly tone; headline under 40 characters
```

The first clause gives the context, the second the user state, the third the tone and the last the constraint.